The "index is out of bounds" error about state comes from client-side fallback, the beta Claude Platform SDK middleware that retries refusals on a list of models. State is the object that records which model answered in a conversation. The error signals that this object was also used with another middleware whose fallback list is longer. Give each client a state object of its own to resolve it.